To make a Model Context Protocol (MCP) server known to Claude Code, a developer registers it on the command line. The registration needs the server's name and the command that launches it, with the name placed first. The Claude Code command for this step is `claude mcp add`, and its general form looks like this:

```bash
claude mcp add [server-name] [command-to-start-server]
```